Each morning an employee at a ski resort reruns a script by hand to see whether Claude has finished the trail guides submitted in bulk the night before. The developer wants the import step to start on its own.

In the Message Batches API, a batch (a group of requests processed asynchronously) is complete when its `processing_status` is `"ended"`. A TypeScript loop can fetch the batch, stop on that value, and otherwise report progress and pause for a minute. `messageBatch` is the object that `client.messages.batches.create()` returned.

```typescript
let batch;
while (true) {
  batch = await client.messages.batches.retrieve(messageBatch.id);
  if (batch.processing_status === "ended") break;
  console.log(`Still processing: ${batch.request_counts.processing}`);
  await new Promise((resolve) => setTimeout(resolve, 60_000));
}
```

The import code goes after the loop. Most batches complete within 1 hour, though the process running the loop has to allow for the 24-hour maximum.